**Should ZDR questions about Claude on Google Cloud go to Google Cloud Support? And what if the answer on Covered Models is no?**

Send them to your Anthropic account representative. On Claude Models on Google Cloud (Anthropic managed), that person is the contact for two things: requesting zero data retention (ZDR), and finding out whether your organization qualifies to use Covered Models under it. Covered Models, which include Claude Opus 5.6, otherwise require 30-day data retention.

If your organization doesn't qualify, two paths remain for workloads that need ZDR. You can keep them on a model that has no 30-day retention requirement, or you can look at the other ways to use a Covered Model.